`"deny"` as the `evaluated_permission` of a tool-use event in Claude Managed Agents (beta) covers three different situations, and the `evaluation` object separates them. An evaluation of type `auto` with `reason_code` `"high_risk"` shows that the server judged the call high-risk. An evaluation of type `auto` with `reason_code` `"indeterminate"` shows a denial made without a determination, such as when the organization is out of credits or at a spend limit. When `evaluation` is absent, the agent named a tool that is not enabled in the session, and the server refused the call without evaluating any policy.